**Q: If I set `ExpiresInSeconds` on a Claude Files API upload, the file is guaranteed to be deleted at that time, right?**

Don't assume that. Expiry in the Claude Files API isn't a guaranteed-deletion control. In the Anthropic C# SDK, `ExpiresInSeconds` on `FileUploadParams` sets the point at which a file expires, between 3,600 and 7,776,000 seconds after upload, and a message that references the file after that point fails. Neither of those is a promise about deletion. Before depending on expiry for data handling, read Anthropic's guidance on file expiration for the Files API. The setting is used through `client.Files`, with no beta header, on SDK 12.41.0 or later.